**Q: Our organization requires approval for each new artifact. How does Claude Code handle plugins and unattended sessions under that policy?**

Claude Code 2.1.327 made two changes that apply to organizations requiring approval of each new artifact.

For plugins, an artifact that only a plugin created or allowed can now be refused. A plugin's involvement alone therefore doesn't guarantee that the artifact goes through.

For sessions with nobody to ask, a new artifact is refused at once. No permission prompt is shown in that case.

Both behaviors are tied to the approval requirement. The 2.1.327 changelog describes them only for organizations that require approval of each new artifact.